**Worked example: reading an inclusion proof for leaf 41**

Suppose the Activity Feed in Anthropic's Compliance API serves an Access Transparency event whose `transparency_log_leaf_index` is 41. To obtain evidence that the event is in the organization's transparency log, a beta feature, you send `GET /v1/compliance/transparency_log/inclusion?leaf_index=41`. An illustrative response follows.

```json
{
  "type": "transparency_log_inclusion_proof",
  "leaf_index": 41,
  "hashes": [
    "mUdyOWMp0zXIq0CDMvSYDUSBl9yAvnTZzdm51RwWpUM=",
    "yR6tDHkAhKvdQSLqQATVjXOo4GM3FDyiKF2XCKTtMUI=",
    "..."
  ],
  "checkpoint": "axt.anthropic.com/25f6429a-3293-49bf-afed-cb312911554b\n42\nCsRlS31ITFHrX9GR5XjyPw8n0MkfrB8Yh2UDHl3Lr3E=\n\n— axt.anthropic.com/25f6429a-3293-49bf-afed-cb312911554b q83vATBEAiB0…(base64)…\n"
}
```

The `type` value never varies, and `leaf_index` echoes the request. Order matters in `hashes`: these base64 sibling hashes form the audit path and run upward from the leaf to the root. The `checkpoint` field contains the latest signed checkpoint, the one this proof verifies against. Its second line is the tree size, here 42, and its third line is the root hash.

One signature line is shown here. Checkpoints served from February 5, 2027, have an ML-DSA-65 signature in addition to the ECDSA one, so a custom verifier must accept multiple lines. Had the signature check failed, the result would be a verification failure to report to the organization's Anthropic account representative or Anthropic support.

Now suppose the call had been made before any published checkpoint covered position 41. The answer would have been `404`, and because the index was read from a served event, a retry after a short pause is the right response. An index that the feed never served gets an indistinguishable `404` and may stay uncovered permanently. A malformed request, such as `leaf_index=-1`, gets `400`.